**Q: Claude answers in most of our Slack channels but ignores direct mentions in the one where we have a few guest users. I thought tagging it always got a reply?**

Channels with guests are an exception. By default, Claude Tag is off in Slack channels that include guest accounts, so even a message containing `@Claude` gets no reply there. An Owner or a Claude Tag admin can turn it on, and they choose the scope: a single channel, a workspace, or all of Slack. Ask whoever runs your Claude plan to look at the guest access setting for that channel.